**Notifications about events outside the session (TypeScript Agent SDK)**

Some task notifications tell a Claude Code session about something that happened elsewhere, and their text may quote a third party. PR activity is an example, though it isn't labeled consistently: it may come with a `subkind` on its `origin` or without one, so code that handles PR activity has to allow for both forms. When the label is there, a TypeScript Agent SDK application running Claude Code v2.1.330 or later sees it as `external-event`.

```typescript
{ kind: "task-notification", subkind: "external-event" } // labeled
{ kind: "task-notification" }                            // also possible for PR activity
```